# Side effects of four administrator actions in Inference hooks

Inference hooks, offered to Claude Enterprise organizations only, send requests to an AI security server for an allow or deny verdict. Owners and Primary owners (the roles holding `organization:manage`) control the settings below. The circuit breaker mentioned here suspends checks after sustained server failures and can normally reset itself through background recovery checks.

| Action | Direct result | Side effect to plan for |
| --- | --- | --- |
| Turn **Enforce verdicts** off | All checks stop within about a minute, and the settings page remains open. | In-flight requests finish under the old setting. Nothing resumes until someone turns the switch on again, because automatic recovery covers trips only. |
| Turn **Allow for your organization** off (**Data and privacy**) | All checks stop. | The Inference hooks settings are unavailable until the switch is back on. |
| Turn **Allow for your organization** back on | A tripped breaker is cleared. | **Enforce verdicts** is forced off and must be enabled again. |
| Click **Rotate secret** under **Request signing** | A new signing secret takes over immediately and is revealed once. | The old secret can't be retrieved, and no request is signed with both. Requests bearing the previous signature can still arrive briefly, and the server has to handle them. |

Neither off switch discards the endpoint configuration, custom headers or signing secret. For work on the server, **Enforce verdicts** is the switch meant for pausing.

An organization with no secret yet sees **Generate secret** on the same button, which creates the first one.

One rule cuts across the table. After a trip, a change to any Inference hooks setting, rotation included, stops the recovery checks. From then on the reset is manual: repair the server and turn **Enforce verdicts** back on.